`plugin_version` in the `claude_plugin_security_scan_completed` event is not a version ID, and no field of a plugin version in the Claude Enterprise Plugins API corresponds to it. It is one of three exceptions to a simple rule: plugin, version and marketplace IDs on the Compliance API Activity Feed equal those the Plugins API returns. The second is `plugin_installation_preference_updated`, which gives the plugin's `name` and `marketplace_id` in place of its `id`. The third is that an event can name a marketplace the API does not list, such as one holding plugins that Anthropic publishes.